# Troubleshooting: a plugin is missing from an Agent SDK session

**Applies to:** the TypeScript Agent SDK (`@anthropic-ai/claude-agent-sdk`). `SDKSystemMessage` declares `plugin_errors` in v0.3.283 or later.

**Symptom.** You passed a plugin through the `plugins` option, and it either doesn't show up or is missing a part.

**Where to look.** Read the system initialization message, the `SDKSystemMessage` with `type: "system"` and `subtype: "init"`, and print its `plugin_errors` array:

```typescript
if (message.type === "system" && message.subtype === "init") {
  for (const err of message.plugin_errors ?? []) {
    console.error(err.plugin, err.type, err.message, err.path);
  }
}
```

The `?? []` matters because the key is omitted when nothing failed.

**Case 1: the plugin is absent from the message's `plugins` list.** It didn't load. The entry's `message` is display text that describes the failure, and its `type` gives an error category.

**Case 2: the plugin is listed in `plugins` and also has an error entry.** It loaded without one of its parts, such as its hooks file.

**Case 3: `plugin` shows something like `inline[0]`.** This field normally holds the failing plugin's ID. A positional tag appears when the directory or archive from your `plugins` option itself failed to load, for example because the path doesn't exist or the manifest is invalid. Use the entry's `path` to match it to your option. `path` appears only in this case and is absolute, and a relative path you supplied has been resolved against the `cwd` option.

**Handling `type`.** Values such as `path-not-found` and `manifest-validation-error` come from an open set. Treat any value you don't recognize as a generic failure.